On a Claude Managed Agents turn that ends without a refusal, expect a `null` where refusal information would otherwise sit. The field in question is `stop_details`, and it is null for all such turns. The rule runs in one direction: a null here does not prove that the turn was accepted, because `stop_reason.type` can be the lone indicator of a refusal. A turn that wasn't refused shows this value:

```json
{ "stop_details": null }
```